**Four generations of thinking control in the Claude API**

Extended thinking lets a Claude model reason before it answers. The way a request governs it depends on the model's generation, and four stages show the pattern. Fragments are in Ruby SDK syntax.

*Stage one: a manual budget.* Models older than Opus 4.6 and Sonnet 4.6 take an explicit token allowance:

```ruby
max_tokens: 16000,
thinking: { type: "enabled", budget_tokens: 4000 }
```

The allowance cannot go under 1024 and has to stay below `max_tokens`.

*Stage two: adaptive on request.* Claude Opus 4.7 and Opus 4.8 use adaptive thinking, written `thinking: { type: "adaptive" }`. A request to either model that leaves `thinking` out gets no thinking.

*Stage three: adaptive by default.* Claude Opus 5 reverses the meaning of silence. Omitting the parameter runs adaptive thinking, so the explicit form and the omitted form are equivalent. The model's default for `output_config.effort`, the effort setting, is `high`.

*Stage four: always on.* Claude Opus 5.5, Claude Opus 5.6 and Claude Sonnet 5.6 offer no off switch. Sending `{ type: "disabled" }` draws a 400 whatever the effort level, and a thinking budget is rejected with a 400 too. Omitting `thinking` and sending `{ type: "adaptive" }` again mean the same thing. Depth is adjusted through `output_config.effort`, whose default on these three models is `medium`.

The step from stage three to stage four changes a default that may never appear in the code: a request with no effort setting runs at `high` on Claude Opus 5 and at `medium` on Claude Opus 5.6.